If a request to create an RBAC Group with the Claude API fails with HTTP status 403, the place to look in the response body is `error.details.error_code`. The code listed for the beta, Claude Enterprise-only endpoint `POST /v1/organizations/rbac_groups` at that status is `sandbox_egress_restricted`. Error handling should cover more than this one case, because the API's general HTTP errors can come back from the endpoint as well.